**Where does Claude Tag learn what "high severity" means for my team during an incident?**

It comes from setup. In Anthropic's claude-tag-oncall plugin, the `oncall-init` skill runs in a team's monitoring channel and writes that team's section of the oncall memory, the shared notes that every channel in the workspace reuses. For severity, `oncall-init` records four things there: the team's own severity levels, what each level means for that team, who declares an incident, and how often status updates go out. Later, the plugin's `incident-investigate` skill draws on that section, so Claude talks about severity in the team's own vocabulary.